Partway through the year, a freelance illustrator wants to see what he has cleared so far and what that pace suggests for the full year. The quarterly estimated tax summary in the tax-season-organizer skill, part of Anthropic's Small Business plugin, has a section for this called the YTD snapshot, where YTD means year-to-date.

It appears directly after the header as bold lines showing three items. The first is year-to-date net profit with its date range. The second is estimated annual net profit, annualized from the year-to-date figure. The third is the business type, such as sole proprietor or S-corp.

The skill tells Claude to flag that business type as assumed, not confirmed. The illustrator should read the label as something for him and his accountant to check, since the summary is marked "For review by your accountant."